# Worked example: one **Always allow**, five Code contexts

A developer runs Claude Desktop 20.12914.0 with the local Microsoft 365 connector. In a Code session that prompts for tools, Claude asks to call `sharepoint_upload_file`, a write tool, and she picks **Always allow**. Claude Desktop adds an allow rule for that tool to her Claude Code settings.

**A different project.** The rule lives in her Claude Code settings, so it covers every project, and Claude uploads without asking.

**A session in WSL or on an SSH host.** An approval she gives there covers only that session. After she updates to Claude Desktop 20.24353.0 or later, **Always allow** on an SSH host can also carry over to later sessions on that host.

**An SSH host with an old Claude Code.** One of her hosts runs a Claude Code version earlier than 2.1.301. Claude asks before every call there.

**A scheduled task in the Code tab.** Her earlier **Always allow** came from another session, so it doesn't count. An approval she gives during the run lasts for that run alone.

**Bypass permissions mode.** Claude calls `sharepoint_upload_file` with no prompt. The mode does not do the same for the eleven tools that keep asking by default: the eight send tools, `outlook_delete_event`, `outlook_respond_to_event`, and `outlook_set_vacation`.

One administrator setting changes the picture. If the connector's `toolPolicy` allows a write tool only by a wildcard, as `outlook_*` does for Outlook tools, Claude asks before every call to it in a Code session, and a task's prompt goes no further than **Allow for this task**.